The organizer of an online book club wants everyone's face visible together when the discussion opens, but the meeting embedded in the club's site starts in a speaker layout. The site uses Client View from the Zoom Meeting SDK for Web, the full-page interface set up with `ZoomMtg.init()`.

The starting layout comes from `defaultView`, a string that accepts `'gallery'`, `'speaker'` or `'multiSpeaker'` and defaults to `'speaker'`. Setting it to `'gallery'` changes what members see first. The Client View skill in the partner-built Zoom plugin (anthropics/knowledge-work-plugins) lists one other string option among the UI settings: `sharingMode`, which accepts `'both'` or `'fit'` and defaults to `'both'`. The club's developer leaves that one at its default:

```javascript
ZoomMtg.init({
  leaveUrl: '/meeting-ended',
  defaultView: 'gallery',
  sharingMode: 'both'
});
```